**Does the Claude Code self-hosted orchestrator keep picking up sessions while all its spawn hooks are running? How would I spot saturation?**

It doesn't keep polling. When every `spawn-runner` hook slot is busy, the orchestrator waits for a free slot before it polls for sessions. The `--hook-concurrency` flag sets the total number of slots.

Two series show the state, and both require Claude Code v2.1.348 or later:

- `claude_code_self_hosted_orchestrator_spawn_hook_slots` is the total number of slots.
- `claude_code_self_hosted_orchestrator_spawn_hook_slots_busy` is the number that are busy.

When the busy value equals the total, the orchestrator is saturated. This process is the optional autoscaler that starts runners as sessions queue in Claude Code self-hosted environments, a public beta on Team and Enterprise plans.